**Waking the right person at a ticketing startup**

An event-ticketing startup uses the Claude Messages API to answer buyers' questions. Any run of 429 responses pages the on-call engineer, who last week spent an hour lowering traffic with no effect. The team wants alerts that separate "slow down" from "the month's spending ceiling is reached".

The error body carries the distinction. When a Messages API 429 comes from the usage tier's monthly spend cap, `error.details.error_code` holds `enforced_spend_limit_reached`. The relevant fields look like this:

```json
{
  "type": "error",
  "error": {
    "type": "rate_limit_error",
    "details": { "error_code": "enforced_spend_limit_reached" }
  }
}
```

This response has no `retry-after` header, and retries fail until access resumes. The alert rule can match that value, halt further attempts, and notify whoever owns the account's spending. The `rate_limit_error` type alone cannot make the split, because ordinary throttling uses it too.